`ArchiveVault` and `DeleteVault` act on a whole Claude Managed Agents vault and on nothing inside it. On Claude Platform on AWS, the first of these AWS IAM actions authorizes `POST /v1/vaults/{id}/archive` and the second authorizes `DELETE /v1/vaults/{id}`. Credentials held in the vault are handled by `UpdateVault`, which covers these routes:

```text
POST   /v1/vaults/{id}/credentials
POST   /v1/vaults/{id}/credentials/{id}
POST   /v1/vaults/{id}/credentials/{id}/archive
DELETE /v1/vaults/{id}/credentials/{id}
```